# Decision guide: is a Claude Desktop SSH session right for this machine?

In a Claude Desktop SSH session, you work in Desktop on your computer and Claude Code runs on a remote machine such as a dev box or cloud VM. Five questions settle whether a given machine is a good candidate.

**Do you need what an SSH session offers?** Choose one when the code you want to work with is on that machine, or when a task should keep going after you shut your laptop.

**Do you trust the machine?** If not, stop. Whoever has taken control of the remote machine can act as you in Claude, and disconnecting doesn't end that. During the time you're connected, they can additionally use some of Claude's tools on your own computer.

**Can you reach it, and is the platform supported?** Logging in with `ssh` from a terminal on your computer must already work. The machine can run Linux, macOS, or Windows on x86_64 or arm64 and must meet the system requirements. With Windows on the remote side, some things work differently, so review them first.

**Does it have the right network access?** The remote machine needs the network access that Claude Code requires. A Linux machine that depends on a proxy or a CA certificate is still usable, but you have to set the proxy or certificate for SSH sessions.

**Will you want to see a dev server in your browser?** That works with one extra step: forward the dev server's port from the remote machine to your computer.